An internal admin screen at a podcast-production company has a dropdown where staff pick the model for agents that jointly prepare show notes. The developer needs to know which IDs belong in it.

Multiagent orchestration in Claude Managed Agents (beta, header `managed-agents-2026-04-01`), which lets one agent coordinate others in a session, supports these twenty models:

- `claude-fable-5-2`, `claude-fable-5-1`, `claude-fable-5`
- `claude-mythos-5-2`, `claude-mythos-5-1`, `claude-mythos-5`, `claude-mythos-preview`
- `claude-opus-5-6`, `claude-opus-5-5`, `claude-opus-5`
- `claude-opus-4-8`, `claude-opus-4-7`, `claude-opus-4-6`, `claude-opus-4-5-20251101`
- `claude-sonnet-5-6`, `claude-sonnet-5-5`, `claude-sonnet-5`, `claude-sonnet-4-6`
- `claude-haiku-5-5`, `claude-haiku-4-5-20251001`

Two of the IDs end in a date, `claude-opus-4-5-20251101` and `claude-haiku-4-5-20251001`, and the dropdown should carry them in that full form. The screen should offer only entries from this list.